**Whose input is "invalid" in `invalid_tool_input`?**

*New developer:* My logs show `invalid_tool_input`, so I've been combing through the arguments of my SQL tool. Am I looking in the right spot?

*Answer:* The code refers to a different tool. In a programmatic tool calling response from the Claude API (Claude calling your tools from code, using `code_execution_20260120` or later), `invalid_tool_input` means that invalid parameters were passed to the code execution tool. It shows up as the `error_code` value on the `code_execution_tool_result` error block inside the response. Contrast that with the `invalid_request_error` for a bad `tool_choice`, which comes back as an HTTP 400 error response. For resolution steps, consult the error documentation for the code execution tool.